A growth marketer has started using an AI tool for her weekly work, and she keeps wondering which jobs to handle in a chat conversation and which to set up as repeatable workflows. She would like to see how a working marketing team draws that line.

Anthropic's on-demand webinar "How Anthropic's marketing team uses Claude Cowork" takes up this question. Austin Lau, who works in growth marketing at Anthropic, explains how he decides what belongs in Claude Cowork versus chat. He then demos three of the workflows he runs in Cowork every week: a morning briefing, a Google Ads search term audit, and a live reporting dashboard. Emily Holman of Anthropic's product marketing is the other featured speaker.